**The four confidence levels of `/customer-research`, compared**

Every research answer produced under the `/customer-research` skill, part of Anthropic's customer-support plugin, is supposed to carry a confidence level. The skill tells Claude always to assign one and communicate it: High, Medium, Low, or Unable to Determine.

| Level | When it applies | Suggested wording |
|---|---|---|
| High | Official documentation or an authoritative source confirms the answer, multiple sources corroborate it, and it is current. | "I'm confident this is accurate based on [source]." |
| Medium | The answer appears in informal sources (chat, email) but not official docs, has one uncorroborated source, or is slightly outdated but likely valid. | "Based on [source], this appears to be the case, but I'd recommend confirming with [team/person]." |
| Low | The answer is inferred from related information, sources are outdated or potentially unreliable, or sources contradict each other. | "I wasn't able to find a definitive answer. Based on [context], my best assessment is [answer], but this should be verified before sharing with the customer." |
| Unable to Determine | No source has relevant information, or the question needs specialized knowledge that the sources lack. | "I couldn't find information about this. I recommend reaching out to [suggested expert/team] for a definitive answer." |

Low still offers a best assessment, while Unable to Determine offers only a referral to an expert or team.

The level stays with the answer when it is saved. In the skill's template for knowledge base entries, a Confidence field and a Last Verified date sit under a heading that states the question or topic. Sections for Answer, Details, Sources, Related Questions and Review Notes follow, the last covering when to re-verify and what might change the answer.